**Noticing that an advisor consultation has begun**

To show a notice when an advisor consultation begins in a Claude Managed Agents session, watch for the creation of a thread and check what it is called. A newly spawned subagent thread in a multiagent session produces the same event type, and both kinds of thread have `workflow_run_id` set to `null`, so only the name tells them apart. The signal to match is a `session.thread_created` event whose thread name is `anthropic.advisor`.